An agency that needs Anthropic's own FedRAMP High authorized application gets Chat and Claude Code through the Claude Desktop app, linked to an environment set aside for government. The FedRAMP High boundary around that dedicated environment belongs to Palantir. Anthropic calls this product Claude for Government, and Claude Code's sign-in and inference within it run through the FedRAMP High boundary.